**Scheduled tasks and background work in a resumed session**

Session-scoped scheduled tasks are restored, with some exceptions, when Claude Code resumes a session from its transcript. Background Bash tasks and monitor tasks aren't restored. A background subagent, background Bash command, or workflow that ended along with the previous process shows up in the resumed transcript as a note saying that it didn't finish.